**Now that skills, connectors, and plugins all share one page in Claude, I'm worried it'll be one big jumble. How am I supposed to tell them apart or find something for my line of work?**

Claude's Plugins page has quick filters that narrow the list to skills or to connectors, and every card shows which type it is. For browsing, there are categories organized by topic, department, industry, or everyday life, so department or industry is the place to look for work-related plugins. When you open a plugin or a connector, both use the same detail page layout.

Free, Pro, Max, and Ultra plans have this page now on the web and in the Claude Desktop app. Team plans get it gradually from November 30, 2026, and Enterprise plans in the following weeks.